**`EventDeltas` together with `var acc`: setup for live previews (Go SDK, beta)**

`EventDeltas` and `anthropic.BetaManagedAgentsEventAccumulator` are the two pieces required for live previews of an agent's messages in Claude Managed Agents. The first is set to `[]anthropic.BetaManagedAgentsDeltaType{"agent.message"}` when the session's event stream is opened. The second is declared with a plain `var`. The Anthropic Go SDK assembles the deltas, which spares the application from joining them.

```go
stream := client.Beta.Sessions.Events.StreamEvents(ctx, session.ID, anthropic.BetaSessionEventStreamParams{
    EventDeltas: []anthropic.BetaManagedAgentsDeltaType{"agent.message"},
})
defer stream.Close()

var acc anthropic.BetaManagedAgentsEventAccumulator
```